# How to spawn the Claude Code process yourself with the TypeScript Agent SDK

The `spawnClaudeCodeProcess` option of the TypeScript Agent SDK lets an application start the Claude Code CLI process with its own function.

**1. Accept `SpawnOptions`.** The function receives `command`, `args`, an optional `cwd`, `env`, and an `AbortSignal` called `signal`.

**2. Produce a `SpawnedProcess`.** This interface needs a writable `stdin`, a readable `stdout`, read-only `killed` and `exitCode`, a `kill(signal)` method, and `on`, `once` and `off` for the `"exit"` and `"error"` events. Node's `ChildProcess` already satisfies it.

**3. Forward the signal.** Pass `signal` as the `signal` option of Node's `spawn()`, so that the process stops after the query is aborted.

```typescript
import { spawn } from "node:child_process";
import { query } from "@anthropic-ai/claude-agent-sdk";

const abortController = new AbortController();

for await (const message of query({
  prompt: "Hello",
  options: {
    abortController,
    spawnClaudeCodeProcess: ({ command, args, cwd, env, signal }) =>
      spawn(command, args, {
        cwd,
        env,
        signal,
        stdio: ["pipe", "pipe", "inherit"],
      }),
  },
})) {
  console.log(message);
}
```

**4. Clean up the surrounding environment.** When the process runs in a VM or container, tear that VM or container down once the signal fires or the process exits.

**5. Allow for the delay.** The signal in `SpawnOptions` doesn't fire at the instant of the abort. Once `Options.abortController` aborts, the SDK first closes the process's stdin so the CLI can shut down cleanly. It aborts `signal` up to about two seconds later, or up to seven seconds later on Windows. Work that must start the moment the caller aborts belongs in a listener on your own `abortController.signal`, which the spawn function can reach from its enclosing scope, as the variable above allows.